Moving a restaurant-reservation bot from raw HTTP to one of Anthropic's client SDKs, a developer deleted all of his header code, reasoning that the library handles it now. His credential is a Developer API key scoped to the organization.

He removed one header too many. The SDKs for the Claude API send the authentication, version and content-type headers automatically, but with an organization-scoped Developer API key the developer passes `anthropic-workspace-id` himself. That header holds the ID of the workspace the request runs in:

```
anthropic-workspace-id: wrkspc_01AbCdEfGhJkLmNpQrStUvWx
```

The ID above is an example, and the bot needs the ID of its own workspace. The requirement follows the key's scope, so it applies equally to direct HTTP requests and to SDK calls made with a Developer API key scoped to the organization.